Five categories make up what Claude Tag read-only mode refuses when a person acts in claude.ai or Slack:

1. Turning Claude on or off.
2. Changing other setting values, such as instructions and the model.
3. Attaching and detaching Claude Tag Bundles, which give Claude access to things such as repositories.
4. Setting up or removing a channel in claude.ai's administrative settings.
5. Disconnecting a Slack workspace in claude.ai.

The Claude Tag read-only mode rules list exceptions to these. The mode is part of the Claude Tag API, a beta for Claude Enterprise organizations only.